A platform engineer at a logistics company is writing a Go setup program. On first run it should create the environment that the team's agents need, and on later runs it should print which ones already exist.

Two beta methods in the Anthropic Go SDK cover this, both under `client.Beta.Environments`. `New` creates an environment with POST /v1/environments, and `List` reads existing environments with GET /v1/environments.

```go
// listParams is an anthropic.BetaEnvironmentListParams
page, err := client.Beta.Environments.List(ctx, listParams)

// newParams is an anthropic.BetaEnvironmentNewParams
env, err := client.Beta.Environments.New(ctx, newParams)
```

Neither method takes an ID argument, only the context and its params value. The results differ in shape: `New` hands back a single `*anthropic.BetaEnvironment`, whereas `List` hands back `*pagination.PageCursor[anthropic.BetaEnvironment]`, a cursor-paginated page of environments.